# Questions and answers: does compaction reset the prompt cache?

These answers apply to threshold compaction on the Claude Messages API, a beta enabled with the `compact-2026-01-12` header and a `compact_20260112` edit. Once input reaches a token trigger (150,000 by default), the API replaces older context with a summary held in a `compaction` block.

**Why does my system prompt get written to the cache again after a compaction?**
The summary is text the cache has never seen, so it has to be written. If the request has no additional cache breakpoints, that change also invalidates the cached system prompt, and both are re-cached together.

**How do I prevent that?**
Mark the end of the system prompt with its own `cache_control` breakpoint. The system prompt is then cached apart from the conversation, stays valid, and is served as a cache read however many compactions follow. The summary is the only new cache entry.

**Can the summary itself be cached?**
Yes. A `compaction` block inside an assistant message accepts a breakpoint directly:

```json
{
  "role": "assistant",
  "content": [
    {
      "type": "compaction",
      "content": "[summary text]",
      "cache_control": { "type": "ephemeral" }
    },
    { "type": "text", "text": "Based on our conversation..." }
  ]
}
```

**Do I pay for compaction again each time I send the block back?**
No. Re-applying an earlier `compaction` block adds no compaction cost, and on such a request the top-level usage fields are accurate.

**How can I tell whether a given request wrote a new summary?**
Look in `usage.iterations`. With the beta enabled, that array is present on every response, including those where nothing was compacted. An entry of type `compaction` shows up only if a new compaction was triggered during that request.